**I'd like to log what's attached to a Claude Managed Agents session, one line per item with its ID and kind. Any gotchas in the PHP SDK?**

One: entries of type `memory_store` carry no `id`, so skip them before reading that property. The beta `sessions->resources->list()` method takes the session ID, and the entries are in the result's `data`:

```php
$listed = $client->beta->sessions->resources->list($session->id);
foreach ($listed->data as $entry) {
    if ($entry->type === 'memory_store') continue; // has no id
    echo "{$entry->id} {$entry->type}\n";
}
```

The check on `$entry->type` comes first for that reason. Entries that get past it print their ID and type; an attached file, for instance, has a resource ID like `sesrsc_01ABC...`.